Priya administers AWS for a media company. The company's sign-in service, IAM Identity Center, lives in one AWS region, while the engineering team calls Amazon Bedrock in another. Before rolling out Claude Code, she wonders whether she must edit every developer's profile so that the two regions line up.

No edit is needed. When Claude Code uses an AWS SSO profile, it asks for role credentials from the IAM Identity Center region given in that profile's `sso_region`. That value is allowed to differ from the region where Amazon Bedrock runs.

Priya leaves `sso_region` pointing at the Identity Center region, and her developers sign in as usual:

```bash
aws sso login --profile=your-profile-name

export AWS_PROFILE=your-profile-name
```